**Claude voice mode troubleshooting: voice not recognized correctly**

Claude voice mode (beta) lets a user speak to Claude and hear it reply. When it is not recognizing the user's voice correctly, there are three things to try:

- Move to a reasonably quiet environment, or switch to push-to-talk mode, where a button is held while speaking.
- Check that the device's microphone permissions are enabled for Claude.
- Speak clearly and at a normal pace.